**Q: How is Ramp data used for tax season, and what happens to card spend that hasn't reached our books yet?**

The tax-season-organizer skill in Anthropic's Small Business plugin uses Ramp in both of its modes. In quarterly mode, Ramp's card spend by category feeds the expense side of the tax estimate. Spend that has not yet synced to the ledger is spend the profit and loss report (P&L) does not know about, so the skill has Claude name it as an adjustment instead of folding it in silently.

In year-end mode, Ramp's vendor and bill records help confirm a payee list that was built from the ledger. The skill's connector query guide puts it this way: "Ramp is a cross-check, not the source of truth."